An events marketer is looking at a fresh table of leads and isn't sure what to do with it. Some of the people may already be in her Apollo contacts, and a colleague wants a copy for a spreadsheet.

After showing the lead table, the Apollo plugin's `/apollo:prospect` skill offers five next actions:

1. Save all leads to Apollo, bulk-creating contacts with `mcp__claude_ai_Apollo_MCP__apollo_contacts_create` and `run_dedupe: true` for each lead.
2. Load them into a sequence: Claude asks which one and runs the sequence-load flow.
3. Deep-dive any company on the list with `/apollo:company-intel`.
4. Refine the search by adjusting filters and re-running.
5. Export the leads as a CSV-style table for easy copy-paste.

The first option addresses her duplicate concern through the dedupe setting, and the fifth gives her colleague text to paste.